**`claude plugin validate` now says my README has no install line. Will this fail my CI, which runs with `--strict`?**

No. Claude Code 2.1.295 (October 8, 2026) added that message as advice only. When a plugin's README lacks an install line, `claude plugin validate` prints the line for you to paste in, and the advice never changes the exit code, even under `--strict`. The same release brought another plugin message you may run into: `claude plugin install`, `claude plugin enable`, `claude plugin disable` and `claude plugin marketplace add` began to warn when the settings file they write to does not load.